**Analyze phase of Claude's investment memo workflow**

The Analyze phase of the single-company investment memo workflow is where Claude turns previously retrieved data into findings. A user can ask Claude to compare one segment's growth with overall company growth, calculate the free cash flow conversion rate, and compare margins with the prior year and with competitors. The same prompt can ask it to identify notable changes in segment mix and to flag customer concentration risks from the business relationships data gathered in the earlier Retrieve phase.